**Describing a tool server that starts from a command**

Diego, a freelance developer, has a script that he starts in a terminal with `python3 notes_server.py --verbose`. It needs one environment variable too. He wants to express that launch as configuration for his Python agent and wonders which keys he can skip.

The Python Agent SDK shape for this is `McpStdioServerConfig`, a `TypedDict` for an MCP server that uses the stdio transport. Only `command`, a string, is required. `args` is an optional list of strings, and `env` is an optional dict that maps strings to strings.

```python
notes_server = {
    "type": "stdio",
    "command": "python3",
    "args": ["notes_server.py", "--verbose"],
    "env": {"NOTES_DIR": "./notes"},
}
```

The `type` field, whose value is `"stdio"`, is optional for backwards compatibility. Diego's older dicts that begin directly with `command` therefore remain valid.